Hana writes a small script for her university's IT office, a Claude Enterprise organization. It should always switch a Plugin to the newest stored build, so she tries sending the word `latest` instead of looking up an ID.

That shortcut does not work with the Update Plugin endpoint of the Plugins API, `POST /v1/organizations/plugins/{plugin_id}`. The endpoint needs two specific identifiers. The Plugin's ID, prefixed `plugin_`, goes in the `plugin_id` path parameter. The version to serve, prefixed `pluginver_`, goes in the string body parameter `served_version_id`, and `latest` is not accepted there. Her request body has to name the version:

```json
{"served_version_id": "pluginver_01KaZmQpRsTuVwXyZ2b4c6d8"}
```

The call serves that version and also pins the served version to it, which cannot currently be undone.